**My understanding is that the initiating-coverage model keeps its documentation inside the workbook, in comments and notes. Correct?**

Yes, that is how assumptions, data sources and complex calculations are handled. Under the documentation standards for Task 2 (Financial Modeling) of the initiating-coverage skill in Anthropic's anthropics/financial-services repository, assumptions are documented with their rationale in blue text cells with comments; blue text marks hardcoded inputs that a user can change. Data sources are noted in cell comments or in a notes section within the tabs. Complex calculations are explained with comments. The standards also call for the methodology to be described.